Field technicians for an elevator-maintenance company open a tablet screen showing five Claude Managed Agents sessions at a time. The developer fetches the list once, slices off five items in the app, and treats the rest of the response as "everything else."

Two things need fixing. First, the server can do the trimming: on Claude API list endpoints that use `page` cursors, the `limit` query parameter caps how many items come back per page. The Sessions API, which is in beta, is one such endpoint:

```
GET /v1/sessions?limit=5
```

Second, the `data` array in a list response is one page of results and may not be the full collection. To find out whether more sessions exist, the app checks the `next_page` response field. A cursor value there goes into the `page` query parameter of the following request, and `null` means nothing is left.